**The `content` source type for Claude citations**

`"type": "content"` is the `source` setting that marks a `document` block as a custom content document in the Claude Messages API. Next to it sits a field that is also named `content`, which holds a list of content blocks. Custom content documents are used with citations, the feature that points from Claude's claims back to supporting passages, when the developer wants control over citation granularity.

```json
{
  "type": "document",
  "source": {
    "type": "content",
    "content": [
      {"type": "text", "text": "First chunk"}
    ]
  },
  "citations": {"enabled": true}
}
```